**Advisor tool ordering in agents that also have planners**

Claude's advisor tool (beta, type `advisor_20260301`) should run before any planner-like tool that the agent exposes, a todo list tool being one example. With that order, the plan from the higher-intelligence advisor model funnels into the executor model's planning tools. Anthropic's suggested system prompt for coding tasks reinforces the early-call pattern. The developer still writes one addition: a funnel-in sentence that points at whichever planner tools this particular agent has.